**Asked by a longtime pair programmer:** With human colleagues I sketch a vague idea and we sharpen it over conversation. Any downside to working that way with Claude Sonnet 5 on code?

**Answer:** There can be. Ambiguous or underspecified prompts conveyed progressively over multiple user turns tend to reduce token efficiency relative to a well-specified description given upfront, and sometimes performance drops too. Suppose you ask Claude Sonnet 5 to "speed up the report page," mention two turns later which query you meant, and add later still that the schema can't change. Putting the task, your intent, and those constraints into the first message can help the model work more autonomously and limit the extra tokens spent after each of your turns.